**Worked example: scoring a Claude escalation classifier**

Suppose a support tool calls Claude to label each ticket `escalate` or `routine`, and the team wants an eval before rewriting the prompt. The labels form a closed set, so a programmatic check fits, and each case's `expected` field holds the literal target label. Had the team chosen pairwise comparison, the field would hold a baseline response, and under a pointwise rubric it might hold that case's rubric text for the judge model.

The hypothetical set has 100 tickets, of which 10 should escalate. The new prompt produces these counts:

| | Labeled `escalate` | Labeled `routine` |
|---|---|---|
| Should escalate | 4 | 6 |
| Routine | 2 | 88 |

Accuracy is 92%, which sounds healthy. Because the set holds positives and negatives, the confusion-matrix metrics belong in the report too:

- Precision, the share of escalations that were right: 4/6, about 67%.
- Recall, the share of true escalations caught: 4/10, or 40%.
- Specificity, the share of routine tickets left alone: 88/90, about 98%.

Recall reveals that most tickets needing escalation slip through, which accuracy concealed.

The runner also logs side-channel metrics, meaning measurements other than quality. Here the team picked latency, cost and output tokens. Each is captured for all 100 cases and gets its own column beside the grade, never blended into it. The summary leads with raw values, in the style of "19.8 s/turn, $0.031/call, 480 output tokens," and adds a comparison such as "33% faster than baseline" only afterward. Production users experience the absolute figure, and a lone percentage could describe a 2 s call or a 20 s one.